Why would a request for a two-sentence summary allow 1024 tokens? In the Python Messages API call below, the extra space in `max_tokens` (the hard limit on generated length) is there for thinking. Speed comes from the choice of Claude Haiku 5.5 and from running it at its cheapest and fastest effort level, `low`. The parameter that passes that level is `output_config`.

```python
client = anthropic.Anthropic()

message = client.messages.create(
    model="claude-haiku-5-5",
    max_tokens=1024,
    output_config={"effort": "low"},
    messages=[{"role": "user", "content": "Summarize this customer feedback in 2 sentences: [feedback text]"}],
)
```